# How to choose the spoken language for Zoom Video SDK transcription on Windows

This procedure follows the C++ live transcription example in the partner-built Zoom plugin, found in the anthropics/knowledge-work-plugins repository on GitHub. It relies on `TranscriptionManager`, the example's wrapper class around the live transcription helper of the Zoom Video SDK for Windows. The spoken language is the language that participants are talking in.

**Step 1: Print what is on offer.** `GetAvailableLanguages()` returns a `std::vector<ILiveTranscriptionLanguage*>`. Looping over it and writing out `getLTTLanguageID()` and `getLTTLanguageName()` shows each language's ID next to its name.

```cpp
auto languages = transcriptionManager->GetAvailableLanguages();
for (auto lang : languages) {
    std::wcout << lang->getLTTLanguageID() << L": " 
               << lang->getLTTLanguageName() << std::endl;
}
```

**Step 2: Identify the code.** The plugin's guide gives six common ones. English is `en`, Spanish is `es`, French is `fr`, German is `de`, Chinese is `zh` and Japanese is `ja`.

**Step 3: Set the language.** `SetSpokenLanguage` accepts a language object rather than a code string, so the code serves to find the matching entry in the list. A `wcscmp` result of zero marks the match, after which the loop can stop.

```cpp
for (auto lang : languages) {
    if (wcscmp(lang->getLTTLanguageID(), L"en") == 0) {
        transcriptionManager->SetSpokenLanguage(lang);
        break;
    }
}
```

Step 3 is also the guide's remedy when transcription comes out in the wrong language, a problem whose cause it gives as an incorrectly set spoken language. The guide's own fix compares against `L"en"` in the same way.